**Unset `inference_geo` in Managed Agents**

`inference_geo` is an optional field in the `model` object of a Claude Managed Agents agent, used to pin the geography serving model requests. Left unset, it pins nothing: each model request follows the workspace's default inference geo as it stands when that request is served. This `model` value has no pin:

```json
{"id": "claude-opus-5-6", "effort": "high"}
```